A longtime shell user edits long prompts in Claude Code with the keyboard alone. After an update he finds that his word-deleting and word-jumping shortcuts stop at different places, and changing the `keybindingFlavor` setting does nothing.

Both observations match Claude Code 2.1.261, released September 4, 2026, which changed the prompt's word-editing keys to match Bash. Ctrl+W deletes back to whitespace. Alt+F and Alt+D stop at the end of a word, and punctuation separates words. The same change left `keybindingFlavor` without any effect, so adjusting it will not bring back the earlier behavior. He can use these keys in the Claude Code prompt the way he uses them in Bash.